An engineer who scripts laptop setup for new hires needs plugin installs to run unattended, but he wants to approve one specific command that he has already read instead of agreeing in general. Claude Code 2.1.271 added `--accept-command <sha256>` to both `claude plugin install` and `claude plugin update` for this purpose. He first runs the install or update with `--json`, which displays the command. Afterwards he adds the flag to the real run:

```
--accept-command <sha256>
```

The flag accepts exactly the command that the earlier `--json` run displayed. It is an alternative to `-y`, so his script uses it in place of that flag for installs and for updates alike.